# Worked example: following a modern-era task in the MCP Inspector

This example uses the MCP Inspector web client on a modern connection, where the protocol is MCP as of the 2026-07-28 revision and tasks come from the extension `io.modelcontextprotocol/tasks`.

**Start the server.** The Inspector repository includes composable test servers driven by JSON configs. With those servers built, run this from the repo root:

```bash
node test-servers/build/server-composable.js --config test-servers/configs/tasks-modern-http.json
```

Add the URL printed on stderr and set Protocol Era to `modern`. The config provides two tools, `modern_task` and `modern_input_task`. Its legacy counterpart is `test-servers/configs/tasks-legacy-http.json`.

**Call a tool.** You will find no **Run as task** option to enable. On this era the choice belongs to the server, which decides request by request whether `tools/call` comes back as a `CreateTaskResult`. Open the Protocol or Network tab and look for `resultType: "task"` in the response.

**Watch the polling.** The only polling method the Inspector uses is `tasks/get`. Since `tasks/list` does not exist on the modern era, pressing **Refresh** polls again the task handles that the client already holds.

**Answer a request for input.** If a task needs more information, it moves to `input_required`. The web client then opens the pending-request modal, its dialog for any request that is waiting on you, and shows the elicitation embedded in the task. Submitting an answer sends `tasks/update` with your `inputResponses`, and the task completes at the next poll.

**Read the result.** The finished task contains its result inline, and the full task object shows `resultType: complete`. No blocking `tasks/result` call appears in the traffic.